A product manager has written up a small bug in his team's tracker, but no engineer will be free to fix it for weeks. He asks whether anything can go from the written request to proposed code. Factory's Code Droid covers that path, according to Anthropic's Factory case study. It is one of Factory's Droids, the AI-powered systems that the company builds to automate software development tasks. The Code Droid can take a ticket from a project management system such as Jira or Linear, work on the task and then create a pull request that implements the requested feature or fix. For the product manager, the input is his ticket and the output is a pull request.